A public library system has twelve claude.ai projects, yet its developer's monthly cost table lists only nine, plus a line with nothing filled in. The table comes from a Usage and Cost Analytics API report grouped by both project and project tag, a beta feature (header `analytics-usage-cost-2026-08-24`) for Claude Enterprise organizations only. A project tag is a key-value label on a project, such as `cost_code`.

Both oddities fit how the report works. It has one row for each combination of project and value that has usage or cost, so a project with neither gets no row. A `null` marks usage with no project or no value:

| Project | `cost_code` | Meaning |
| --- | --- | --- |
| an ID | `CC-4410` | tagged project |
| an ID | `null` | project without a value |
| `null` | `null` | usage outside any project |

The blank line is the last case.